**Two agents, web tools not configured: one saves and one doesn't. Why?**

*On our self-hosted Claude Managed Agents server, nobody has set up web tools yet. Agent A uses the default toolset and saved fine. Agent B lists a web tool explicitly and can't be saved.*

Both results match how a self-hosted server behaves before web tools are set up. An agent that names a web tool and leaves that tool on can't be saved, which explains Agent B. Agent A is the one to watch: agents with the default toolset run without web tools, and you get no error about it.

If either agent needs the web, turn on the server setting for web tools. Web tools also depend on your server's inference provider, so check that too.